A `content_too_large` result for a PDF doesn't depend on that file alone. Claude's web fetch tool returns this error code when the fetched PDF would make the request exceed the PDF page or size limits, and the PDFs and images already in the conversation count toward those limits. Taking those existing PDFs and images out of the conversation can let the same fetch succeed.